# Decision Guide: When and How Strictly to Run Claude Code Evals

An eval suite is a set of prompts with pass/fail checks that tells you whether an agent still works to the same standard after its model is swapped or a prompt is rewritten. Claude Academy's AI-native SDLC playbook treats it as the AI-native counterpart of stage-gate QA. A team adopting it for Claude Code has four questions to settle.

**Are you ready to start?** Continuous evals assume that a CLAUDE.md and a feedback loop (the playbook's Stage 4: Test) are already in place. They also require a CI system able to run Claude Code non-interactively, and an API key that has budget for the eval runs.

**Continuous or offline?** The continuous approach runs the suite whenever the agent's configuration changes. An offline run on a set cadence is the alternative, and some teams may prefer it depending on the use case.

**If continuous, what starts a run?** Use both a schedule and any change to CLAUDE.md, skills, or hooks. That configuration directs the agent's work, which is the reason to regression-test it like code. The example GitHub Actions workflow, `.github/workflows/agent-evals.yml`, combines a path filter with a nightly cron:

```yaml
on:
  pull_request:
    paths: ['CLAUDE.md', '.claude/**', 'evals/**']
  schedule:
    - cron: '0 2 * * *'
```

Edits to the eval files themselves match `evals/**`, so they start a run too.

**How many evals must pass?** The example workflow demands all of them. It counts failing evals in a shell variable and finishes with these lines:

```bash
echo "$failed eval(s) failed"
[ "$failed" -eq 0 ]
```

A perfect score is one option. Once the suite holds 20 to 50 evals, the team may choose a lower threshold.